A junior engineer has Claude Code open for the first time and is staring at the empty prompt, unsure what an AI coding agent is worth asking. She doesn't want to set up a toy project just to experiment.

She doesn't need one. The Claude Code communications kit suggests three first prompts to try on the repo a user is already in:

- "The test in [file] is flaky — figure out why and fix it"
- "Walk me through how [module] handles [X]"
- "Look at my working diff and tell me what's risky before I push"

The brackets are placeholders for her real file, module and topic, for instance "Walk me through how the billing module handles refunds." The kit's announcement has her run `/init` once beforehand, which makes Claude write a `CLAUDE.md` with the project's build commands and conventions.